During a trial with a shared key, Lars never had to type a model name into his team's desktop Claude app. Now he is switching everyone to personal logins and wonders why the setup asks him to add models by hand.

The difference comes from the authentication method. When Claude Desktop on 3P (Claude Desktop configured with a third-party inference provider) connects to Claude Platform on AWS with an API key or a helper script, the app discovers the models that the workspace offers. With AWS sign-in or an AWS profile, the administrator lists them.

So Lars opens **Developer > Configure Third-Party Inference…** and adds at least one entry under **Models**. The model IDs match those on the Claude API, for example:

```
claude-sonnet-5-5
```